**Our nightly batch jobs run on a mix of Sonnet, Haiku and older Opus models. Is the longer batch output an Opus 4.7 exclusive?**

It covers nine models. On the Message Batches API, the `output-300k-2026-03-24` beta header lifts the output limit to 300k tokens for:

- **Opus:** Claude Opus 5.5, Claude Opus 5, Claude Opus 4.8, Claude Opus 4.7 and Claude Opus 4.6
- **Sonnet:** Claude Sonnet 5.5, Claude Sonnet 5 and Claude Sonnet 4.6
- **Haiku:** Claude Haiku 5.5

Match your jobs against exact version numbers. Claude Opus 5.6, Claude Sonnet 5.6 and Claude Fable 5.2 are not among the nine named, so don't assume that the header applies to them. The higher limit is a beta feature and is specific to the Message Batches API, not the synchronous Messages API.